# Worked Example: Adding a Market Sizing Section with Claude for PowerPoint

Priya, a consultant on a Team plan, needs a new section in a client deck. She uses Claude for PowerPoint, the add-in that is generally available on Pro, Max, Team, and Enterprise plans.

**Setting her preferences.** Before starting, Priya opens Settings in the add-in sidebar and types "always use one-line bullets" into the Instructions field. That preference now applies to every conversation she has in PowerPoint. It does not carry over to Excel or Word, where Instructions are separate.

**Generating on the template.** The client's template is already loaded, so she writes: "Create a market sizing section, 3 slides covering TAM, SAM, SOM with supporting visuals." Claude takes layouts, fonts, and colors from the template's slide master and follows its formatting rules.

**Bringing in the workbook.** Her quarterly figures sit in an open Excel workbook. Because Claude for PowerPoint shares context with Claude for Excel, Word, and Outlook, the same conversation can span her deck and that workbook, as well as a document or her inbox.

**Building visuals.** She asks, "Create a bar chart comparing Q1 to Q4 performance." The result is a native PowerPoint chart that she can edit directly. On another slide she writes, "Turn these bullets into a process flow diagram," and again receives an editable visual rather than a static image.

**Working through the afternoon.** The conversation grows long. Auto-compaction handles this: the add-in automatically compacts longer conversations into new ones to avoid running out of context, which lets her carry the whole workflow through a single conversation.